**What still compacts after you disable auto-compact**

Switching off automatic compaction in Claude Code, for example with `{"autoCompactEnabled": false}` or the **Auto-compact** toggle in `/config`, has a side effect worth knowing: idle compaction stops along with it. Compacting by hand is unaffected. When a conversation grows long and you want it compacted with auto-compact disabled, you can still run the manual `/compact` command.